**If I set `response_inclusion` to `"excluded"` on web search, won't I lose the thinking and tool blocks I need to send back on the next turn?**

No, the setting is narrower than that. On the Messages API, `"response_inclusion": "excluded"` on the `web_search` and `web_fetch` tools keeps only their results inside the code execution sandbox and out of the response. Everything else still comes back: thinking, text, `server_tool_use` blocks, code-execution results, and compaction. The June 25, 2026 Claude Cookbook agentic search harness round-trips that remaining content with `model_dump()` in the Python SDK. Its search tool, callable from code execution, is defined as:

```python
{
    "type": "web_search_20260318",
    "name": "web_search",
    "max_uses": 10_000,
    "allowed_callers": ["code_execution_20260521"],
    "response_inclusion": "excluded",
}
```